**We're on Claude Platform on AWS. I copied the telemetry destination test command for api.anthropic.com and swapped in our ID. Is that all I need to change?**

The host and the authentication change too. On Claude Platform on AWS, the beta Test a Telemetry Destination call goes to a regional AWS host and is signed with SigV4, AWS's request signing scheme:

```bash
curl https://aws-external-anthropic.$AWS_REGION.api.aws/v1/organizations/telemetry_destinations/$DESTINATION_ID/test \
    -X POST \
    -H 'anthropic-version: 2026-10-21' \
    --aws-sigv4 "aws:amz:$AWS_REGION:aws-external-anthropic" \
    --user "$AWS_ACCESS_KEY_ID:$AWS_SECRET_ACCESS_KEY" \
    -H "x-amz-security-token: $AWS_SESSION_TOKEN" \
    -H "anthropic-workspace-id: $ANTHROPIC_AWS_WORKSPACE_ID"
```

Supply your region, AWS access key pair and session token, and pass your workspace ID in `anthropic-workspace-id`.